**Writing a scheduled job that tags Claude projects through the Admin API. What should its first call be?**

Begin every run by listing your organization's tag keys. In the project tags beta (beta header `ce-project-tags-2026-10-09`), that is the List Project Tag Keys endpoint:

```
GET https://api.anthropic.com/v1/organizations/apps/project_tag_keys
```

If this request returns a `404` error, stop the run instead of moving on to the projects. Do this at the start of each run, not only the first time the job is deployed. The listing also lets you check the tag key names that you plan to send, which must match each `key` exactly, including case.